# Worked example: a self-hosted marketplace on a Windows laptop

An administrator distributes plugins to Claude Desktop on 3P from a plugin marketplace, a catalog kept in a git repository. The entry has `"source": "git"`, and its `url` points at `git.example.com` on port 8443. One Windows laptop fails with `CRYPT_E_NO_REVOCATION_CHECK (0x80092012)`, which means git couldn't check whether a certificate was revoked.

**Step 1: build the address.** The workaround uses two per-server git settings, and for GitHub their address is `https://github.com/`. For a `"source": "git"` entry the address is `https://`, the host name and any port from `url`, and a closing slash: `https://git.example.com:8443/`.

**Step 2: write the settings at the system level.** Settings that the marketplace clone needs go in git's system-level file on each device, so the administrator opens a terminal as an administrator:

```powershell
git config --system http.https://git.example.com:8443/.sslBackend schannel
git config --system http.https://git.example.com:8443/.schannelCheckRevoke best-effort
```

**Step 3: check the right git.** This laptop has two git installations, and each reads its own system-level file. Claude Desktop runs whichever `git` comes first on the user's `PATH`. In the user's terminal, this command lists that git's system-level settings along with the file that holds each one:

```powershell
git config --system --show-origin --list
```

Both settings need to be in that list.

**Step 4: retry.** The user clicks **Retry** in the banner on the **Plugins** page. Git now clones from `git.example.com:8443`, continues to refuse any certificate that Windows finds revoked, and treats other servers as it did before. Had the error remained, the address would be the thing to check, since a mismatch produces no warning from git.